Server logs show a debate coaching site fetching the same policy paper three times in a row, once for each question it puts to Claude: arguments for, arguments against, and key figures.

A single download is enough. A Python script can fetch the bytes with `httpx2`, base64-encode them once into a `pdf_data` string, and reuse that string in several Message Batches API entries, each with its own prompt and `custom_id` label. Here `pdf_url` holds the paper's address:

```python
import base64
import anthropic
import httpx2

pdf_data = base64.standard_b64encode(
    httpx2.get(pdf_url, follow_redirects=True).content
).decode("utf-8")

prompts = {
    "for": "List the arguments in favor.",
    "against": "List the arguments against.",
    "figures": "Extract the key figures.",
}

client = anthropic.Anthropic()
message_batch = client.messages.batches.create(
    requests=[
        {
            "custom_id": label,
            "params": {
                "model": "claude-opus-5-6",
                "max_tokens": 1024,
                "messages": [
                    {
                        "role": "user",
                        "content": [
                            {
                                "type": "document",
                                "source": {
                                    "type": "base64",
                                    "media_type": "application/pdf",
                                    "data": pdf_data,
                                },
                            },
                            {"type": "text", "text": prompt},
                        ],
                    }
                ],
            },
        }
        for label, prompt in prompts.items()
    ]
)
```

The three answers are retrieved after the asynchronous batch finishes processing.